Is the goal to substitute an arbitrary value for a struct, or to bring back parameters that were saved as raw JSON? The answer picks the function in the Anthropic Go SDK. Bringing back saved JSON favors `param.SetJSON`, present since v1.20.0, which shows readers that a round trip is intended and spares you the type argument. Substitution in general, such as the number 12 in place of an object, belongs to `param.Override[T](any)`.

```go
param.SetJSON(b, &params)                          // restore from raw JSON b
custom := param.Override[anthropic.FooParams](12) // FooParams is illustrative
```